To keep fully paid QuickBooks invoices out of an inflow projection, accounts receivable rows are narrowed to those where `balance_due > 0`, and this happens before any inflows are computed. When the connector doesn't expose `balance_due`, known PayPal/Stripe settlements are subtracted from the invoice total first, and the invoice is included only after that adjustment. Both instructions are given to Claude by cash-flow-snapshot, a skill in Anthropic's Small Business plugin.